**Q: After linking the Claude package, does every prompt in my app get sent to Claude? I want some features to stay on the device.**

Linking the package doesn't reroute anything. With Claude for Foundation Models, the beta Swift package for Apple's Foundation Models framework, your app determines which model handles the work. Each `LanguageModelSession` uses the model you pass to it, so only sessions given a Claude model talk to Claude:

```swift
let model = ClaudeLanguageModel(name: .sonnet5, auth: auth)
let session = LanguageModelSession(model: model)
```

In that snippet `auth` is your credential. For features that should stay local, pass Apple's on-device model to those sessions instead. Both models share the same session API, so switching is a matter of changing the `model:` argument.